Approving each web lookup has become tedious for the developer of a birdwatching app, whose agent only handles species names and public sighting notes. He has already listed the ornithology sites he trusts and asks whether the prompts can go.

For searches, they can. In Claude Managed Agents (beta), `allowed_domains` on `web_search` limits which sites the results come from. It places no limit on what the query contains. The permission policy therefore depends on the data: `always_ask` if the agent handles anything you would not want sent in a search query, and `always_allow` otherwise. Species names fall in the second group.

`web_fetch` is different, because a fetched URL can carry data to the site it points to. Give it `auto`, so the server evaluates each call. In Python, inside the agent toolset's `configs`:

```python
configs = [
    {"name": "web_search", "enabled": True, "permission_policy": {"type": "always_allow"}},
    {"name": "web_fetch", "enabled": True, "permission_policy": {"type": "auto"}},
]
```